A support team may want customers to come away from an automated chat feeling that it was human-like and aware of context. Anthropic's customer support agent guide says that Claude's language understanding allows conversations with those qualities, more so than chats with other LLMs (large language models). The guide presents this as a reason to choose Claude when the priority is natural, nuanced conversation.